# Worked example: reading an iOS Simulator test run from Claude Code events

A developer asks Claude, in Claude Desktop, to launch an app in the iOS Simulator, fill in a search field and open a link. With Claude Code v2.1.213 or later exporting OpenTelemetry events, the handled actions arrive as `claude_code.host.mobile_simulator.action` records.

Beyond the standard attributes, `event.timestamp` (ISO 8601) and the ordering counter `event.sequence`, the records in this run share these values:

```text
event_origin: "sdk_host"
event_origin_server: "ccd_session"
sdk_host.device_platform: "ios"
sdk_host.tool_name: "mcp__Claude_Code_iOS_Simulator__control"
```

The tool name follows the `mcp__<server>__<tool>` form. The action-specific attributes tell the rest.

1. **`launch`** carries `sdk_host.bundle_id`, the app's bundle identifier. An identifier that failed validation would read `"invalid"`.
2. **`tap`** picked the search field by its text, so `sdk_host.action_state` names the element property that was compared: `"label"` by default, otherwise `"value"` or `"role"`. The text is not in the event.
3. **`text`** carries `sdk_host.text_length`, the length of the text to be typed.
4. **`press_key`** reports `sdk_host.action_state` as `"return"`. The same attribute holds the named option on `set_appearance`, `set_keyboard` and `rotate` calls, such as `"left"` for a rotation.
5. **`touch_path`** carries `sdk_host.point_count`, the number of gesture samples, as `touch2_path` calls do too.
6. **`open_url`** carries `sdk_host.url` and `sdk_host.url_scheme`. The host and path survive, any user name and password are removed, and query values and the fragment become `redacted`. Query parameter names may remain. A `file:` URL, or one without a host, would yield only the scheme.
7. **`button`** reports `sdk_host.button_name` as `"HOME"`.